Every Friday, Anika, a data analyst, copies Claude Code figures from admin screens into a spreadsheet that feeds her company's internal dashboard. The company is on Claude Enterprise, and she would prefer a scheduled job that pulls per-person activity and cost automatically.

The Claude Enterprise Analytics API is the fit for programmatic usage and cost reporting. It returns per-user engagement and Claude Code metrics, namely commits, pull requests and lines of code, and it has usage and cost endpoints as well. That covers both halves of her dashboard. A colleague in IT who wants to script changes to the organization has a different need and a different interface: the Admin API covers programmatic organization management, while the Analytics API handles reporting.